**Q: Output preference is set to "Best for skill." That means report-builder gives me the HTML page, correct?**

Correct. In Anthropic's Small Business plugin, the `Output preference` stored in the owner's `## Business context` block decides the format of the report page. When it reads "Best for skill," the report-builder skill uses the visual artifact, which is an HTML page in the house style and also the skill's default format. The stated reason is that a report is read on screen and compared week to week. The page arrives after the chat summary and the XLSX workbook, and both of those are still delivered.